**One of our Anthropic telemetry destinations shows traces as not enabled in Terraform. I assume that means its trace configuration got wiped and we'll have to set it all up again?**

No, the configuration is still there. In the Anthropic Terraform provider's `anthropic_beta_telemetry_destinations` data source, `items.traces.enabled` is a Boolean that says whether the destination receives traces. A destination whose `enabled` is false keeps its other settings.

The other attributes under `items.traces` are `content_mode`, `endpoint_url` and `max_content_bytes`, and you can read them from the same data source to check what the destination has configured. All of them, including `enabled`, are read-only there.